# Questions administrators ask about Code keys in Claude Desktop on 3P

**We install the configuration file with a script and never set `remoteFileDownloads`. What can users download?**
With no admin policy, an unset key means `all`, so users can download every file type that is not blocked from an SSH host or WSL in Code. Set `limited` in the script-installed file. With an admin policy in place, unset allows documents, images and small text. The key has existed since version 5.1231.0, and its third value is `none`.

**After we pushed an MDM profile holding only `remoteFileDownloads`, WSL sessions stopped working. Why?**
By itself in a profile, the key marks the device as managed. WSL sessions on that device then depend on a machine-wide `disableWslSessions` value of `false`.

**Shell commands lost network access at the same time. Should we add `allowedEgressHosts` to that profile?**
The loss can last until the user lists hosts in Setup. Placing `allowedEgressHosts` in the profile would replace the user's configuration, so weigh that first.

**We set `codeModeWithSandboxEnabled` to `true`, and Code Mode is still unavailable. What blocks it?**
That key lets people turn on the experimental Code Mode in sandboxed sessions, where Claude's scripts then run outside the sandbox. Code Mode remains off when you connect through the Claude API, a gateway or a proxy, when you limit built-in tools, or when `allowedWorkspaceFolders` is set. Also check Claude Code's managed settings on the device and on SSH hosts. Each file or profile that requires a sandbox needs `allowCodeMode` set to `true` under `sandbox`.